# Runbook: turning Projects off in a Team or Enterprise organization

Projects in Claude Code (public beta) run work as threads. A thread is a cloud session unless the member lets Claude run it on their own computer. Follow these steps to switch the feature off and halt work that is in progress.

**Step 1. Turn off the setting.** Go to **Organization settings > Projects** (claude.ai/admin-settings/projects) and turn off **Project coordinator**.

**Step 2. Tell members what changes.**

| While the setting is off | Result |
| :- | :- |
| Open, read, pause, archive, or delete a project | Still allowed |
| Send a message or start a thread | Blocked |
| Cloud scheduled tasks in a project | Skip their runs |
| Threads that were already running | Not interrupted |

Where the message box was, members see text such as "Project coordinator is off for your organization. Ask your admin to turn it on."

**Step 3. Ask members to stop running threads.** The toggle doesn't interrupt them, so each member acts according to where the thread runs:

- For cloud threads, the member pauses the project with the **Pause** button in **Project settings > Advanced**.
- For threads on the member's own computer, the member quits the desktop app or `claude remote-control`, depending on which one they used to connect the folder. Pausing the project leaves such a thread running.

**Step 4. When Projects come back.** After **Project coordinator** is on again, members resume the projects that they paused.